OffDeal's internal eval is a benchmark that scores how accurately Archie, the investment bank's agent built on the Claude Agent SDK, answers complex, multi-part mergers and acquisitions (M&A) queries. The queries are executed over real production data and often span 10 million to more than 100 million tokens of deal context. According to Anthropic's case study, every test case is evaluated against actual deal outcomes and human-verified data.